Backwards compatibility when fields are added is a design priority for Anthropic's Java client for the Claude API: a class gaining a field should not amount to a breaking change. One kind of class cannot meet that goal, because giving it a new field is not backwards compatible. For this reason the Anthropic Java SDK is written without data classes.